Kwame maintains several repositories and keeps Claude Code open in a few of them. More than once he has typed a request and then wondered which folder and which git branch that window was on, so he keeps a second terminal beside it just to check.

A custom status line in Claude Code covers this need. The status line is the way to customize what appears at the bottom of the Claude Code interface. Kwame can configure it to show the working directory and the git branch, and it can also display the current model or other context that he wants in view.

Themes are a separate setting. The `/theme` command chooses a Claude Code color theme, while the status line determines the content at the bottom of the interface.